A payroll manager at a retail chain assumes that a departing cashier can be paid on the next regular payday, with unused vacation forfeited under company policy. Both assumptions need checking. According to the termination-review skill in the employment-legal plugin (Anthropic's claude-for-legal repository), final-pay timing varies widely by state and often depends on whether the employee was terminated or resigned. The skill tells Claude to research the currently operative rule, including any waiting-time or late-pay penalties. Accrued paid time off (PTO) gets its own research: whether the jurisdiction requires payout, and how that requirement interacts with an accrual-cap or use-it-or-lose-it policy. Claude cites primary sources for both rules and verifies that they are current, so the manager's payday and vacation questions are answered for the cashier's own state.